**Q: If we skip the determination time during a Claude for Manufacturing supplier escape run, we can just fill it in later from the other records, can't we?**

The skill says you cannot. The supplier-escape-to-alternate-source skill in Anthropic's Claude for Manufacturing plugin keeps three timestamps, and `determination_made_at`, written when the supplier-caused flag is raised, falls between `escape_detected_at` and `rfq_issued_at`. The skill calls it the one that gets dropped and the only one that cannot be reconstructed afterwards. It tells Claude to say so beside the stamp on every run:

```
determination_made_at — the middle of the three; this cannot be reconstructed afterwards.
```

The line is there because a later reader who sees the stamp without it would assume it could be backfilled.